**Why is `workspace_id` null on my Anthropic cost report rows? I assumed null meant the data was broken.**

Nothing is broken. In a response from Get Cost Report, the legacy Claude API endpoint at `GET /v1/organizations/cost_report`, `workspace_id` identifies the workspace that a cost item belongs to, with a value such as `"wrkspc_01AbCdEfGhJkLmNpQrStUvWx"`. It is `null` in two cases: the request didn't group by workspace, or the cost belongs to the default workspace.

To see IDs, pass `workspace_id` in the `group_by[]` query parameter. Items that still show `null` after that are default-workspace costs. Since this endpoint is part of the legacy Usage and Cost API, anything new should be built on `GET /v1/organizations/analytics/cost`.